Mei leads a data team whose reporting agent runs from a shared repository. She wants to decide for this particular agent which of the team's add-ons come along, instead of leaving it unexamined.

The Claude Agent SDK treats two kinds of extension separately. The `skills` option controls which skills load, and the `plugins` option controls which plugins load. Mei sets either or both in the options object for the session. The names are identical whether she uses TypeScript's `Options` or Python's `ClaudeAgentOptions`, with no camelCase or snake_case variant to remember.

She should check one more option when a skill seems to be missing. Claude Code reads the working directory to determine where session skills are discovered, and `cwd` sets that directory. Its default is the working directory of her process.